**A compile error after copying a snippet across languages**

At a parcel-locker company, a Go developer borrows a colleague's Java code that turns on a file feature still in beta. The `.addBeta()` call doesn't exist in Go, and the Rust team hits a similar mismatch.

Each Claude SDK spells the Files API's beta namespace, and the place where beta names are passed, in its own way:

| SDK | Beta namespace | Betas go in |
| --- | --- | --- |
| Python, TypeScript, Ruby | `client.beta.files` | `betas` |
| C#, Go | `client.Beta.Files` | `Betas` |
| Java | `client.beta().files()` | `.addBeta()` |
| Rust | `client.beta().files()` | `.add_beta()` |
| PHP | `$client->beta->files` | `betas` |

In PHP, the classes are in `Anthropic\Beta`. The Go developer therefore uses `client.Beta.Files` with `Betas`, and the Rust team uses `.add_beta()`. All of this applies to Files features in beta. Ordinary file calls use the stable namespace, such as `client.Files` in Go.